Anthropic's AI-native SDLC playbook advises stating a quantifiable target so that Claude can check its work without asking the engineer. Its three examples are "All tests in test_status.py pass," "the screenshot matches the attached mock," and "the endpoint returns 200 with the new field". The playbook also makes verification part of "done" through an instruction in `CLAUDE.md` to run the tests before reporting a task complete and to show the output. Its sample wording, covering build, test and lint, reads:

```
Run all three before reporting any task complete, and paste the output.
```